**Full data exports in Claude Enterprise**

Full data exports are a Primary Owner capability in Claude Enterprise. They pull the organization's data wholesale instead of presenting it for review case by case. A full data export is easy to confuse with the Compliance API, the record that carries activity feed events, chat data and file content, but the two are separate capabilities.